**Q: What shapes can a participant's video take in the Zoom Layers API, and which versions support them?**

There are six cutout shapes, passed as the `cutout` value of `drawParticipant`. The Zoom plugin's immersive-mode guide in Anthropic's knowledge-work-plugins repository lists them with these versions:

- `"person"`: AI background removal (v5.9.3+)
- `"rectangle"`: rounded rectangle (v5.11.0+)
- `"standard"`: full uncropped video with squared corners (v5.11.3+)
- `"circle"`: circle (v5.11.3+)
- `"square"`: square with rounded corners (v5.11.3+)
- `"verticalRectangle"`: vertical rectangle with rounded corners (v5.11.3+)

According to that guide, every cutout has 30px rounded corners except `"standard"`. An app that wants the full video frame with square corners would therefore pass `cutout: 'standard'`.